How does Anthropic learn that a new Google Cloud project belongs to your company? A builder of inventory chatbots for hardware stores hits this question while arranging to keep the stores' retained Claude prompts in its own bucket.

Offering Enterprise Frontier Safeguards (EFS, in beta or Preview) to customers on Claude models on Google Cloud (Google managed) starts with linking each project in the Verification Portal at portal.anthropic.com:

1. Open **Linked accounts** and click **Link account**.
2. Choose **Google Cloud** and type the project ID.
3. Run the gcloud commands that the portal displays, then click **I've granted access**.
4. Pick **Customer use** and click **Verify**.

Check which Anthropic organization you are signed in to before you begin, because you cannot unlink a project yourself. Avoid a project that already serves production traffic, since its requests can be refused during setup.